No beta header and no separate `code_execution` entry are needed to have Claude filter web results with code on the Claude API. Declaring a web search or web fetch version dated `_20260209` or later is enough on Claude 4.6 and later models, including Fable and Mythos. The capability ships inside those tool versions and switches on by itself, under the name dynamic filtering.

```json
{ "tools": [{ "type": "web_search_20260318", "name": "web_search" }] }
```